A research lab wrote a small program that runs on each scientist's computer and gives Claude tools for querying lab instruments. Half the machines are Windows and half are Macs, and the program's location and launch arguments differ between them.

In Claude Desktop on 3P this is a local (`stdio`) entry in `managedMcpServers`, and one entry can cover several operating systems. The lab's administrator puts the Windows values of `command`, `envHelper`, and `args` in the entry itself. Values for the other systems go under `platformOverrides`, where `darwin` stands for macOS. An override replaces the whole value, so `args` is written in full there, and app versions from before `platformOverrides` use the entry's own values on every device.

Location matters too. Every file that `command`, `envHelper`, and `args` name, and any script that `envHelperArgs` names, should be installed in a folder that only administrators can change.